**Java, Go, PHP and some shell scripts here. What's the user profile option called in each Anthropic SDK?**

The spelling varies, but every form makes the SDK or the `ant` CLI add the `anthropic-user-profile-id` header, which attributes a Claude API request to an end customer's user profile. Java uses `.userProfileId()`, PHP uses `userProfileID`, C# and Go use `UserProfileID`, and the `ant` CLI takes `--user-profile-id`. In Python it is `user_profile_id`:

```python
client = anthropic.Anthropic()

message = client.messages.create(
    model="claude-opus-5-6",
    max_tokens=1024,
    messages=[{"role": "user", "content": "Hello, Claude"}],
    user_profile_id=profile_id,
)
```

Here `profile_id` holds the customer's `uprof_` ID, read from your own customer record.